Every test shopper on an insurance broker's prototype chat is offered the same price, whether the car is a new SUV or a fifteen-year-old hatchback. The developer copied Anthropic's Python customer support example for the Claude API and suspects Claude is ignoring the details.

The constant comes from the application's code. With client-side tool use, Claude supplies arguments and a local function does the calculation. The example's function is a stub, a placeholder that waits 1 second and returns a fixed monthly premium of 100 USD:

```python
import time


def get_quote(make, model, year, mileage, driver_age):
    """Returns the premium per month in USD"""
    time.sleep(1)
    return 100
```

None of the five arguments affects the output. To produce real prices, the broker replaces the function body with code that obtains the quote, which can be a call to an HTTP endpoint or a database.